To learn about an unfamiliar MCP client, an authorization server can fetch the client's details from the `client_id` itself. After authenticating the user and noticing that the request carries a URL, such as `client_id=https://app.example.com/oauth/metadata.json` alongside `redirect_uri=http://localhost:3000/callback`, the server retrieves it:

```
GET https://app.example.com/oauth/metadata.json
```

JSON comes back holding `client_id`, `client_name`, `redirect_uris` and other fields. The Model Context Protocol (MCP) proposal SEP-991, created 2025-07-07, calls this JSON a Client ID Metadata Document.